Aisha builds firmware tooling for a smart-thermostat maker. She has a long shell script that runs all her checks, and she has been pasting its full text into Claude Code conversations, where it takes up room each time.

A better home for it is a skill folder. In Claude Code, a skill is a folder containing a `SKILL.md` file, and scripts can sit in that folder too. Claude executes those scripts rather than loading their contents into context, the material Claude is holding while it works. A skill can therefore carry its own tooling. Aisha saves her script as `check.sh` inside the folder of her verification skill, where it runs all the gates (the checks a change must pass). `SKILL.md` describes what to do, and `check.sh` does the running.